Pre-installed Python libraries in the Claude API's code execution tool fall into several groups. For data science, the container has pandas, numpy, scipy, scikit-learn and statsmodels. Visualization is covered by matplotlib and seaborn, and math by sympy and mpmath. The utilities are tqdm, python-dateutil, pytz and sqlite3. File processing libraries are pre-installed as well. The container has no internet access, so other packages cannot be installed at runtime.